For `Local sessions are not available.`, a 404 from the Claude Compliance API's endpoints for sessions on users' machines, the handling has two stages. When every local session call returns it, the list call included, leave your queued session IDs in place and try them again on the next scheduled run. If the response keeps coming back, contact your Anthropic representative and supply the `request-id` response header.